`getDailyUsageSummary(year, month)` produces a month's Zoom usage summary in the partner-built Zoom plugin's "Minutes Calculation for Billing" guide. It calls `GET https://api.zoom.us/v2/report/daily` with `year` and `month` as parameters. For every entry in the response's `dates` array it adds up `meetings`, `meeting_minutes` and `participants`. The original array is returned too, as `dailyBreakdown`.

```javascript
const summary = response.data.dates.reduce((acc, day) => {
  acc.totalMeetings += day.meetings;
  acc.totalMinutes += day.meeting_minutes;
  acc.totalParticipants += day.participants;
  return acc;
}, { totalMeetings: 0, totalMinutes: 0, totalParticipants: 0 });
```